A marketing coordinator has two recurring jobs for Claude: a Monday roundup of campaign numbers and a Friday cleanup of draft files. She wants a different permission mode for each, and she has been deleting and recreating them in the hope that the mode changes.

Recreating isn't needed. In Claude Desktop on third-party (3P), each job is a scheduled task, a prompt saved with a schedule, and a task in the Claude tab has a **Permissions** setting. Where her administrator has set `autoModeEnabled` to `true`, she can choose **Auto** or **Manual** under **Permissions**, either while creating a task or later while editing it. She might set the roundup to **Auto** and the cleanup to **Manual**.

**Auto** has one more condition: it needs a model that supports it.